File paths in place of file contents, size and success metadata in place of tool output, and shortened summaries in place of full tool inputs are what to expect from OpenTelemetry logging for Cowork and Claude Code. Whether prompts and responses are included depends on the content-capture settings. To get actual tool result content or file contents through this channel, Claude Code offers an optional setting with a size cap. For retrieving session content, Anthropic recommends the Compliance API for Claude Enterprise organizations instead.